**Q: Claude Mythos 5.2 has a published price, so I assumed anyone could use it. How do I actually get access?**

A published price doesn't mean open access. Claude Mythos 5.2, Claude Mythos 5.1 and Claude Mythos 5 all have limited availability: only organizations verified through Anthropic's verification programs can use them. The Cyber Verification Program is one such program, described at https://support.claude.com/articles/14604842.

To request access, your organization applies to the verification program that covers its use case. The listed Claude API price for Claude Mythos 5.2 is $8 per million base input tokens and $40 per million output tokens, while Mythos 5.1 and Mythos 5 are listed at $10 and $50.